Claude Haiku 5.5 has two lifecycle dates to record. Anthropic released the model on October 7, 2026, and lists its retirement as not sooner than October 7, 2027. The gap between them is exactly one year. The second date is a lower bound, so it marks the earliest point at which `claude-haiku-5-5` could be retired and does not announce that retirement will happen on that day.